A museum's digital guide chats with visitors for a whole afternoon, and its developer wants the app to ask for a condensed history whenever a visitor pauses at the café. Before writing code, the developer needs to know what the request must carry and whether anything rules the approach out.

The fit is compaction on demand, a beta feature of the Claude API in which the application requests a server-written summary of older turns. It takes two identifiers:

- The beta header `compact-2026-09-04`
- The top-level `compaction` parameter

One restriction deserves a check early in the design: compaction on demand is not available with message threads. If the guide uses threads, message threads are covered under compaction at a token threshold instead, which has its own beta header. The developer should also confirm that the platform in use supports on-demand compaction.